**Q: Checking my understanding: Zoom doesn't have just one MCP URL, and Docs and Whiteboard each get their own?**

Yes. The troubleshooting guide in the Zoom plugin for Claude lists three separate MCP server endpoints:

- Zoom MCP: `https://mcp-us.zoom.us/mcp/zoom/streamable`
- Zoom Docs MCP: `https://mcp.zoom.us/mcp/docs/streamable`
- Whiteboard MCP: `https://mcp-us.zoom.us/mcp/whiteboard/streamable`

The hostnames differ. Zoom MCP and Whiteboard MCP are on `mcp-us.zoom.us`, while Zoom Docs MCP is on `mcp.zoom.us`. Sending a request to the wrong one of these surfaces is a cause of the error `Can not found tool: ... in this MCP Server` (`-32602`), and running `tools/list` shows the tool names a given server currently exposes.